**Zoom plugin: React Native compatibility and Expo support**

The version drift guidance of the Zoom plugin, a partner-built Claude plugin in Anthropic's knowledge-work-plugins repository, includes a recommendation about frameworks. For the Zoom Meeting SDK React Native wrapper, it advises reconfirming two things: the React Native framework compatibility window, meaning the range of React Native versions that are compatible, and the Expo support status. The recommendation is one of several that the guidance gives because the wrapper and the native SDKs evolve.